Scheduling, intake, billing, compliance, and crisis management are the five home care operations that Anthropic names as automated by Claude in one customer deployment. Anthropic describes Claude's role there as the "operational backbone for home care," rolled out across 400+ agencies. The company behind that deployment is Zingage, whose team is led by co-founder and CEO Victor Hunt.